**I have `Bash(git push *)` in my ask rules, yet Claude Code pushed in auto mode without prompting me. Bug?**

Probably not a bug. Check how the command was written. The ask rules `Bash(git push *)` and `Bash(gh pr create *)` match only commands that begin with `git push` or `gh pr create`. If Claude writes the push another way, such as `git -C <dir> push` or `git -c <key>=<value> push`, the command starts differently, the rule doesn't match, and no checkpoint happens.

When you need a checkpoint that catches those variants, add a PreToolUse hook. A hook of that kind can inspect the full command text rather than relying on how the command begins.